Mei's data team has its own shell runner, exposed through an MCP (Model Context Protocol) server named `workspace`. She wants commands to go through it, and so far she has relied on a line in the prompt asking Claude to please avoid the built-in shell tool.

The TypeScript Agent SDK has an option for this substitution: `toolAliases`. It is a `Record<string, string>` that maps built-in tool names to MCP tool names, so Claude calls her MCP implementation in place of the built-in. The key is the built-in tool and the value is the MCP tool that stands in for it.

```typescript
query({
  prompt: "Run the nightly export",
  options: {
    mcpServers: { workspace: workspaceConfig },
    toolAliases: { Bash: "mcp__workspace__bash" },
  },
});
```

No aliases exist by default, since the option is undefined.